**I'm simulating Claude Tag's allow/block decisions from `GET /domains` output. Can I trust the result for entries marked `read_only`?**

Not fully. Normally, in an Anthropic-hosted environment, Agent Proxy checks channel, workspace, Slack-defaults and wider Bundles in order and stops at the first level with a matching domain entry or credential. A read-only entry is an exception: it can have its own priority, which changes its place in that order, and the Claude Tag API doesn't show the priority.

An entry has `read_only` set to `true` when it holds a setting that the API can't set, so the flag means a priority is possible. A condition or an approval requirement also makes an entry read-only. The API is in beta and for Claude Enterprise organizations only.